Memory that outlasts compaction (the step in which a long session's context is condensed) can come from something as plain as a filesystem. Pairing that filesystem with the ability to write, read and run code also helps an agent deal with obstacles, in contrast to the usual practice of supplying very specific and nuanced tools. Anthropic reported both points on July 22, 2026, in an article about the Recon Agent, the autonomous cyber investigator that AI cybersecurity company Outtake built using Claude Code and the Claude Agent SDK.